A ban such as "Do not use markdown in your response" says what to leave out but never describes the response you are after. When prompting current Claude models, among them Claude 4.6 and later and Claude Haiku 4.5, turn the ban around and describe the desired form: "Your response should be composed of smoothly flowing prose paragraphs." Phrasing a format request this way, as something to do, is the technique of telling Claude what to do instead of what not to do.